**We've already built an MCP integration that gives Claude access to our tools. Does adding a skill on top get us anything?**

According to Anthropic's "Complete Guide to Building Skills for Claude," it does. For people building MCP integrations, the guide says skills add another powerful layer, one that helps turn raw tool access into reliable, optimized workflows. The integration supplies access to the tools, while a skill, which is a folder of instructions, teaches Claude how to handle a particular task or workflow. The guide covers patterns for these MCP-enhanced workflows and points builders in your position to its "Skills + MCP" section and category 3.